**The key benefit of a chaining workflow**

A chaining workflow sends Claude a series of smaller, sequential requests in place of one big prompt, and its key benefit is focus. Given one specific task at a time, Claude can concentrate on doing that task well. A single combined prompt has Claude juggle multiple requirements simultaneously. For developers using the Claude API, this is the main reason to keep steps such as topic selection, research and script writing in separate requests.